Why would a short answer use so much of its allowance? A developer of a home renovation cost estimator asks this after seeing a turn come close to its output cap while showing little text, with Claude's visible reasoning stopping partway through.

The estimator calls `claude-opus-5-6` on the Claude API with strict tool use, meaning `strict: true` on its pricing tools so that inputs follow their JSON Schema. One possible cause is a strict call that did not match its schema, or that named a client tool missing from the request. Such a call has two effects on thinking. Thinking that the response never returns can still count toward the output token limit, and the response might contain no further thinking blocks.

The estimator should not infer token use from visible content alone, and its interface should tolerate turns where thinking blocks stop appearing.